**Q: How does Claude actually get at a memory store in Managed Agents? I assumed there was a dedicated "remember" call.**

It works through ordinary files. In Claude Managed Agents (public beta as of April 2026), a memory store is a named container for text files that persists across sessions. Once you attach one to a session, it shows up as a directory inside the agent's environment, the container the agent runs in, at `/mnt/memory/{store-name}`. Claude reads and writes files in that directory with its standard file tools.

For example, a store named "Shopper Preferences" was mounted at `/mnt/memory/shopper-preferences`. The session response tells you the exact path, as this Python snippet shows:

```python
for resource in session_one.resources:
    if resource.type == "memory_store":
        print(f"Mounted at {resource.mount_path}")
```

Here `session_one` is the object returned by `client.beta.sessions.create(...)`.